ListToolsRequest/ListToolsResult and CallToolRequest/CallToolResult are the main message pairs that developers work with in the Model Context Protocol (MCP). They belong to the specific message types defined in the MCP specification, which an MCP client and MCP server exchange once they are connected. The first pair covers finding out which tools the server provides, and the second covers running one of them.